Each time Yusuf starts a Claude Code session in a new worktree, a separate file tree for parallel work, his app refuses to boot. The environment variable file is ignored by git, so he copies it over by hand, along with a local config file. Committing them to version control is something he wants to avoid.

A `.worktreeinclude` file removes the manual step. It sits at the repo root and lists git-ignored files that Claude Code copies into each worktree. It is useful for an environment variable file or a local config that every worktree needs but that shouldn't be committed.

Yusuf creates `.worktreeinclude` at the root of his repository and lists his two git-ignored files in it. The next time he runs `claude --worktree feature-auth`, both files are copied into the new worktree.